**Causes to check when `sensitivityLabels` doesn't block**

`sensitivityLabels` lists the Microsoft Purview labels that Claude Desktop's local Microsoft 365 connector should block. If Claude reads content with a listed label, there are three causes to check:

- The list sits inside `toolPolicy`, on another kind of entry, or under a misspelled field name.
- The device runs an earlier Claude Desktop version. Files are checked from 2.37337.1 and email from 5.1231.0.
- Microsoft reported no label, or a different label, for the item.